**Q: Half the fixes for Claude Tag in Slack say "send this to your admin." I pinged our Slack admin and she had no idea what I meant. Wrong person?**

Quite possibly. For Claude Tag, the Claude app you mention as `@Claude` in Slack, "your admin" means whoever manages your organization's Claude account at claude.ai. That person is often someone other than the Slack administrator, so it's no surprise your Slack admin didn't recognize the issue. If you don't know who manages the Claude account, ask whoever set Claude up in your workspace. One case does belong with the Slack side: if `@Claude` is silent across a whole workspace or a whole Enterprise Grid, the fix usually needs a Slack admin.